**Controlling Claude Code centrally across an organization**

An organization that wants one configuration to outrank whatever its developers put in their user or project settings can have an administrator deploy it centrally. Claude Code calls this tier managed settings. Two caveats apply. Some values remain open for developers to alter or extend, and the server-managed variety works as a client-side control, so in certain situations a session runs without applying it.